**The error `Path contains ".."` in Claude Code**

A message that starts like the one below means a plugin entry in a Claude Code `marketplace.json` has a relative `source` with `..` in it, and the entry counts as invalid. Relative paths begin at the marketplace root, the directory containing `.claude-plugin/`, so the corrected value is `"./plugins/my-first-plugin"`. The command that reports this problem is `claude plugin validate`.

```text
Path contains "..": ./../plugins/my-first-plugin
```